Every file attached to a Claude Managed Agents (beta) session ends up somewhere below `/mnt/session/uploads/`, and only the rest of the path is up to the developer. By default the rest is the file's ID, giving `/mnt/session/uploads/<file_id>`. To get a location such as `/mnt/session/uploads/q3/sales.csv`, the file resource carries an absolute path that is appended to the uploads root, and the `q3` folder is created automatically. The field that holds this path is `mount_path`, shown here in a TypeScript `resources` entry:

```ts
{ type: "file", file_id: file.id, mount_path: "/q3/sales.csv" }
```